**FAQ: what happens to a deployment when its agent changes?**

These answers cover scheduled deployments in Claude Managed Agents (beta header `managed-agents-2026-04-01`). A deployment pairs an agent and an environment with a cron schedule, and each trigger attempt normally writes a deployment run record.

*I updated my agent. Will tonight's run use the new version?*
No. The deployment stays on the agent version it already has, even after the agent changes. To bring it forward, update the deployment and pass the same agent ID in the `agent` field, which moves it to the agent's latest version.

*Someone archived one of my agent's subagents. What breaks?*
At the next trigger, a failed run is recorded with `agent_archived_error` and the deployment is paused. Recovery takes three steps in order. First, update the agent so the subagent is removed or replaced. Second, update the deployment with the same agent ID in `agent`; this step is needed because the deployment would otherwise keep the old version. Third, unpause.

*What if the deployment's own agent is archived?*
The deployment is archived automatically in the same operation.

*And if that agent is deleted?*
The result is the same but arrives later: the next scheduled trigger finds the agent missing and archives the deployment at that point. In both the archived and deleted cases, no deployment run is written and no more sessions are created, so the run list will not contain an error explaining the silence.

*Can I bring an archived deployment back?*
No. Archiving is terminal, whether it follows from the agent or from calling `client.beta.deployments.archive(id)` in the Python SDK. The schedule stops and the deployment accepts no further modification. When a stop needs to be reversible, pause the deployment instead.